A retail analytics agent asks a data warehouse connector for a year of transactions. The connector finishes the query, but the agent reports that it received an error and has no rows to work with.

The connector is an MCP server, and the agent runs on a self-hosted Claude Managed Agents server. That server enforces an 8 MiB limit on MCP tool results. A result over the limit is refused, and the model reads an error in place of the data.

This is different from long text in a custom tool result, which the self-hosted server cuts without warning. For the warehouse connector, the remedy is to keep each result within 8 MiB, for instance by having its tool return monthly totals or a narrower range of dates.